# Reading `updated_fields` together with the event name

Claude Tag changes appear in the Activity Feed while the Compliance API is on for an organization. The Claude Tag API is in beta and is available only to Claude Enterprise organizations. In event names, an "agent" is a Slack channel or workspace, and a "proxy profile" is a Claude Tag Bundle.

Three of these events list what changed in a field called `updated_fields`:

- `ccr_agent_updated` covers the settings of a channel or workspace.
- `ccr_agent_proxy_profile_updated` covers a Bundle.
- `ccr_agent_proxy_credential_updated` covers a credential. Its list is empty when the organization uses a customer-managed encryption key or couldn't be checked for one.

The lists use the feed's own names, and one name has two meanings. In `ccr_agent_updated`, `system_prompt_addendum` means that the `instructions` setting of a channel or workspace changed. In `ccr_agent_proxy_profile_updated`, the same string means that the Bundle's instructions changed. A filter on the string alone mixes the two, so it must also check the event name. The Bundle event reports that the instructions changed without holding their text.

A Bundle event has two other names: `github_installation_permissions` stands for repositories, and `plugin_ids` stands for plugins.

Channel and workspace settings are translated in several ways. `guest_policy` keeps its name. `model` and `environment_id` are reported as `default_model` and `default_environment_id`. `enabled` is reported as `slackbot_version`, a name that gives no hint of the setting behind it. `reply_mode` becomes two names, `self_sleep` and `wake_level`, and both are listed on every change to it. An event that lists exactly that pair describes one changed setting, not two.